**"Your own certificates" in MCP tunnel setup**

"Your own certificates" is the collective name for two certificate options of a Claude Enterprise MCP tunnel: **Your own server certificate** and **Your own CA**. Picking either one means the Owner doesn't create a setup token, the token that can add or revoke a certificate authority (CA) on the tunnel. When several clusters share a single CA, the engineer has to choose from these two.